Stepping away from her desk during a long parallel run, a platform engineer doesn't want to return and discover that one agent quietly froze. The gap inventory prompt in Anthropic's Claude Code Migration Kit makes that Claude's responsibility: "Stalls are yours to heal, not mine to notice." While workers classify sites, each writes rows to its own shard file, `migration/inventory.<category>.tsv`. The prompt sets a progress invariant on those files: shard row counts must grow between polls. If a worker shows no growth for three minutes, it is treated as failed. Its rows are recovered from the journal or disk, and the stall is reported. The engineer learns of the failure from that report rather than by watching the row counts herself.